Hannah leads a product team, and a teammate has just moved to another project. She removed him from the sharing list of an unreleased app prototype, but he opened it yesterday, and she wonders whether he can still get back in.

He can't. Access to a Claude Design project preview is controlled by signed tokens, which are short-lived passes proving that someone is allowed in. Each time a person opens the preview, Claude checks the token again against the current sharing permissions. Since Hannah took away his access, he is locked out right away, and having viewed the preview earlier doesn't change that. In Claude Design, removing someone's access in the sharing permissions is the step that cuts off the preview.